**What's the difference between a "promptable" and a "non-promptable" offering on Claude Platform?**

*I keep seeing these two words and can't tell which one my product is.*

The distinction is about how much freedom your own customers have. Anthropic calls them "end customers." A promptable offering lets end customers give Claude open-ended instructions and receive open-ended output. A non-promptable offering reliably limits the instructions, the output, or both.

Both sides have to be open for an offering to be promptable. Restricting just one side is enough to make it non-promptable, provided the restriction is reliable, meaning your product enforces it. A coding assistant that writes whatever code people request is promptable. A fraud check that shows only "approved" or "declined" is non-promptable.